A marketing manager asks a legal question ten minutes before a planning call and presses for an immediate yes or no. The honest position is that the answer isn't clear yet.

The `is-this-a-problem` skill, in the product-legal plugin of Anthropic's `claude-for-legal` repository, is designed for fast triage, normally returning ✅ Fine, ⚠️ Needs a look or 🛑 Hold within a minute. Uncertainty is one of the cases it lists under when not to use the skill. In that case it tells Claude to say:

"I'm not sure, let me look properly"

The reasoning it gives is that "a wrong fast answer is worse than a slow right one." Speed is the skill's goal, but that goal gives way when the answer is uncertain. The marketing manager hears that the question needs a proper look instead of receiving a verdict chosen to meet her deadline.